**`auth: { google: {} }` for Claude apps gateway telemetry**

`auth: { google: {} }` is an option for `telemetry.forward_to` destinations in the Claude apps gateway, added in Claude Code 2.1.284 (September 28, 2026). It let the gateway export telemetry straight to Google Cloud's OTLP (OpenTelemetry Protocol) endpoint, authenticating with the gateway's own Google Cloud credentials. The option is written on the destination as:

```
auth: { google: {} }
```